**Need the exact model IDs that accept a `"running"` tool result. Haiku included?**

Yes, `claude-haiku-5-5` is supported. A `tool_result` block with `status: "running"` belongs to async tools, a stable feature of the Claude Messages API. These models support it:

- Fable: `claude-fable-5-2`, `claude-fable-5-1`, `claude-fable-5`
- Mythos: `claude-mythos-5-2`, `claude-mythos-5-1`, `claude-mythos-5`
- Opus: `claude-opus-5-6`, `claude-opus-5-5`, `claude-opus-5`, `claude-opus-4-8`
- Sonnet: `claude-sonnet-5-6`, `claude-sonnet-5-5`, `claude-sonnet-5`
- Haiku: `claude-haiku-5-5`

The Claude API offers all 14, but the available subset varies by platform. Claude Platform on AWS, for example, offers async tools on none of the Mythos models, so confirm that your model is covered on the platform you deploy to.